If a laptop is compromised, build infrastructure should stay out of its reach; if a build server is compromised, production databases should refuse its queries. The receiving service is where this gets enforced, by admitting only the callers that its policy names, with each workload identified by a cryptographic identity of its own. Segmenting the network remains useful for cutting noise and blast radius, though only as a fallback layer. Anthropic's guidance "Preparing your security program for AI-accelerated offense" names this practice isolating services by identity.